The Astravue App's tools for Claude span nine areas: tasks, subtasks, dependencies, custom fields, statuses, tags, time tracking, saved filters, and workspace members. Its Claude marketplace listing presents these tools as a complement to the Astravue workspace, meant to sit "alongside the workflows your team already uses."